When several callers share one self-hosted Claude Managed Agents deployment and need to be kept apart, they should not be handed the server API key, which is meant to stay with administrators. They instead get access through group membership, with each group mapped to either the `user` role or the `developer` role. That mapping depends on single sign-on being turned on for the deployment.